A show-notes generator for podcasters parses each Claude API response with a simple branch: reasoning goes to a log, answer text goes to the editor, and anything else raises an error. The developer wants to know whether those two branches are enough once thinking is in use.

They aren't. Thinking, which lets Claude reason through a problem before it answers, has two kinds of block. One is the ordinary thinking block, and the other is the redacted thinking block. A response can include either, so a parser that knows only the first kind can fail on a valid response.

The fix is a third branch that recognizes redacted thinking blocks and keeps them instead of throwing. Like thinking blocks, they can arrive in a streamed response and can be sent back to the API, so the streaming code and the history builder need the same branch.